After a long session building a Claude Code plugin, a game developer has lost track of which files exist and what to do next. Phase 8 of `/plugin-dev:create-plugin`, the guided workflow in Anthropic's plugin-dev plugin, includes a summary that covers both questions.

The workflow has Claude mark all todos complete and then list what was created: the plugin's name and purpose, the components (how many skills, agents and so on), the key files and their purposes, and the total file count and structure. The summary also gives next steps, namely testing recommendations, publishing to the marketplace if desired, and iteration based on usage.

One further action is optional. Claude may suggest improvements, such as additional components that could enhance the plugin, integration opportunities or testing strategies, but the workflow doesn't require these suggestions.